After a small trial of an AI coding tool went well, an engineering manager must bring in the rest of the organization. Several veteran developers doubt the tool is useful, and other teams dislike waiting their turn.

Anthropic's article "How to scale agentic coding across your engineering organization" suggests considering a hackathon as a kickoff event that unites the organization, rather than a phased rollout where teams wait for access. Pilot users share the techniques and prompts they have developed while everyone experiments together.

The article gives its reasons. The format demonstrates capabilities in a low-stakes environment, and engineers who are skeptical about AI assistance often change their perspective after hands-on experience. The collaborative atmosphere also surfaces creative applications that the pilot group may not have considered. It advises keeping the event accessible and energizing, and notes that food helps with both attendance and morale.